**When should I rerun the health audit on an eval for a Claude app?**

At two points. Run the eval health audit (the check that the cases, harness, metrics and grader are sound and that there is enough signal) once more before the first full paid pass over the case set. Run it again before round 1 of a hillclimb, the iterative process of tuning a prompt or configuration against the eval's score. This holds whether you built the eval yourself with the checks in mind or verified someone else's existing eval. An earlier audit does not replace these two, which sit just ahead of spending money on a full run and ahead of letting the scores steer your changes.